**Decision Guide: Choosing a Timebase Atlas Task Component**

The Timebase Atlas plugin, listed on the Claude marketplace, divides its work among named components. The five situations below each point to one of them.

**Claude Code is not yet linked to Atlas, or the link has stopped working.** Choose connect. It sets up the connection between Claude Code and a Timebase Atlas MCP server and repairs one that is failing. It applies whenever the user wants to add, set up or sign in to Atlas from Claude Code.

**Several domains need the same definitions.** Choose build-library, which creates or extends a shared library. Such a library holds reusable entity types, properties, data types, enumerations, relationships and functions, and domains obtain them by importing it.

**A property should be tied to a Timebase Historian tag.** Choose bind-historian-tags. After finding the tags, it matches them to instances and properties, determines the binding paths for a whole series, and checks property ranges and pins.

**A property should be computed.** Choose calculate-properties, which works on a domain or a library. It writes a function consisting of a typed signature and a C# body, connects that function to the property through a Calculated strategy in an instance map (a `.map.json` definition), and compiles.

**The domain is compiled and someone has a question about it.** Choose query-atlas. It writes a query in Cypher and runs it with `ExecuteCypherQuery`, answering questions about what exists, what is connected to what, and upstream and downstream impact traces.